The Zoom Video SDK UI Toolkit for Web supplies ready-to-use video components so that a developer does not have to build the interface from scratch. Its official docs are at https://developers.zoom.us/docs/video-sdk/web/ui-toolkit/, and its GitHub repository is `zoom/videosdk-zoom-ui-toolkit-web`. On npm it is published as `@zoom/videosdk-zoom-ui-toolkit`, installed with this command:

```bash
npm install @zoom/videosdk-zoom-ui-toolkit --save
```

These three resources are listed in the UI Toolkit reference of the Zoom plugin in anthropics/knowledge-work-plugins.